How is a request described in the Anthropic C# SDK? As an object: an instance of a `Params` class, handed to the client method that matches it. The Claude API's response is then deserialized into an instance of a C# class. For sending a message, with `client` as an `AnthropicClient` and `Anthropic.Models.Messages` imported, that looks like this:

```csharp
MessageCreateParams request = new()
{
    MaxTokens = 1024,
    Messages = [new UserMessageParam { Content = "Name three sorting algorithms." }],
    Model = Model.ClaudeOpus5_6,
};

Message reply = await client.Messages.Create(request);
```

The input is a `MessageCreateParams`, the return value is a `Task<Message>`, and the method is `client.Messages.Create`.